**Comparison: what the subpoena-triage memo supplies and what counsel decides**

The subpoena-triage skill in Anthropic's claude-for-legal litigation-legal plugin writes a memo whose opening notice reads "NOT A SUBSTITUTE FOR OUTSIDE COUNSEL." The template divides the work between the memo and licensed counsel familiar with the forum. In the table, `[SME VERIFY]` is the tag the template puts on items awaiting a reviewer's confirmation.

| Topic | The memo supplies | Counsel supplies |
|---|---|---|
| Overall role | A structured classification and scoping read for fast decisions on deadlines, holds and engagement | Jurisdiction-specific analysis |
| Rules | References that are starting-point heuristics | Confirmation for the forum |
| Privilege | A first-pass read of attorney-client and work-product issues and of other privileges (trade secret, HIPAA, state, common interest), both tagged `[SME VERIFY]` | The final call on the merits |
| Objections | A framework table | Finalized objections |
| Motions | A recommendation on whether to move to quash | Motions practice |

The objections framework has five columns: Objection, Legal basis, Applies to, Strength and SME verified?. Its rows cover relevance, burden, privilege, duplicative and other objections. The privilege row, based on attorney-client privilege and work product, arrives pre-rated "strong (always)". That rating does not exempt it, because every row requires `[SME VERIFY]` for jurisdiction, rule currency and waiver risk before being asserted in writing.

Besides the motion-to-quash question, the memo's two-paragraph recommendation says what to do, sets the objection and production postures, and addresses whether outside counsel or the in-house team handles objections. The opening notice gives one threshold for that choice: engage outside counsel for any subpoena above routine third-party document scope.